**I've installed the Atlan plugin in Claude Code and want it to run SQL. Is that available by default?**

It is not on by default. SQL execution is one of three additional tools in the Atlan plugin for Claude Code that are available only via tenant feature flags. The other two are structured asset search and DSL-based querying. Of the plugin's 15 MCP tools, 12 are enabled by default, so installing it does not by itself give you these three. They depend on the feature flags for your tenant.